**How `claude --resume <session-id>` looks up a session**

`claude --resume <session-id>` makes Claude Code search for a saved transcript with that ID, starting in the current project and continuing through every other project on the same machine. Before v2.1.223, the search was narrower: it covered only the current project directory and its git worktrees. On those older versions, run the command from the directory the session last worked in. A search that finds no match ends with `No conversation found with session ID: <session-id>`.